Two engineers at a recipe site disagree in code review. Dana's search function scores documents by multiplying vectors element by element and summing, while Luis insists that she must also divide by the vector lengths.

For Voyage embeddings, both are right. Embeddings are numeric vectors that represent text, and Voyage AI supplies them in the Claude Cookbook's Retrieval Augmented Generation guide (July 2, 2024). Its evaluation set states that similarity between two Voyage embedding vectors can be calculated with either dot product, Dana's method, or cosine similarity, which Luis describes. The methods are equivalent because Voyage embeddings are normalized to length 1, so dividing by the lengths changes nothing.

In plain Python, with `a` and `b` as two Voyage vectors:

```python
similarity = sum(x * y for x, y in zip(a, b))
```

The equivalence depends on that length-1 normalization.